**Q: I'm new to this. After the Claude API switched models on me, do I have to clean up the assistant message before adding it to the history?**

Only in one situation. With server-side fallback (beta), a `fallback` content block marks the point where one model declined and another took over. Editing matters only when the refusal came partway through a stream, because then blocks sit ahead of the last `fallback` block.

Three kinds of content always stay: each `fallback` block in its original position, all `text` blocks on either side, and everything after the last `fallback` block. The trimming happens before that last block. There you drop `tool_use`, `thinking`, `redacted_thinking` and `connector_text` blocks, plus any `server_tool_use` block without a result. Send no `tool_result` for a dropped `tool_use`.